**How skill verification fails in the MCP Inspector CLI**

An MCP server that returns an empty skill catalog does not pass verification, because confirming zero skills would be a false pass; the MCP Inspector CLI ends `skills/list --verify` with exit `13` and the name `skills_empty`. A skill that breaks SEP-2640 on conformance, digest or size ends the run with `7`. If the read bounds prevent checking every skill, the code is `8`. Adding `--require-digests` makes a skill with no advertised digests fail with `9`.

```bash
mcp-inspector --cli node build/index.js --method skills/list --verify --require-digests
```